A junior engineer at a publishing house, Mei, submits a pull request for the bot that says yes to editors' requests for a higher spending cap. Her error handling has two branches: success, and one named 403 failure. The reviewer asks what happens with every other kind of failure.

The reviewer has a point. The bot uses the Claude API's beta Approve Spend Limit Increase Request endpoint, `POST /v1/organizations/spend_limit_increase_requests/{spend_limit_increase_request_id}/approve`. Its own error code is `sandbox_egress_restricted` (HTTP 403, found in `error.details.error_code`), but that code is not the complete set of failures. Like any Claude API method, this endpoint can also return the general HTTP errors.

Mei therefore needs three branches: a 200 response holding the approved request, the `sandbox_egress_restricted` case, and a fallback that catches any other error status and logs the response body.